Using Drive files in a new Claude conversation doesn't require connecting Google again. The user turns the connector on in that conversation, and Claude can work with Drive there. Choosing files by hand, for a chat or for a project's knowledge, relies on the same setup. All of it follows from a single connection of the Google Drive connector, made in the connector settings.